**Holding partial output after an empty response**

An async tool call starts a job, Claude returns an empty response that the application omits from `messages`, and partial output arrives while the job continues. That output should not be sent yet. It can wait for the call's final result. For earlier delivery, resend the request to the Claude API, get Claude's response, and then send the output in a late result. The block in the last `user` message stays untouched because it is the call's first running result, where output doesn't belong.